# Reading the content blocks of a Claude Haiku 5.5 response

A Messages API response holds a list of content blocks, each labeled by a `type` field. What comes first in that list on Claude Haiku 5.5 depends on the request.

| Request setting | How the Claude Haiku 5.5 response can begin |
| --- | --- |
| No `thinking` field | With thinking blocks, since adaptive thinking is on by default |
| `tool_choice` set to `any` or a named tool | With the tool call and no thinking before it |
| `tool_choice: {"type": "auto"}` | With thinking, before the model uses a tool; the prompt says when to use it |
| A small `max_tokens` | With thinking that uses up the limit, ending in `stop_reason: "max_tokens"` before any text |

Several parsing rules follow from the table.

Position zero is not the answer. A parser has to pick blocks by `type`.

An empty thinking block is normal. By default its `thinking` field is blank and only the `signature` is filled in. Summarized thinking, which Claude Haiku 4.5 returned, needs this setting:

```json
"thinking": { "type": "adaptive", "display": "summarized" }
```

Blank blocks still travel back. When the application returns tool results, it passes the `thinking` blocks along unmodified.

A response with no text points to the limit. A `max_tokens` chosen for Claude Haiku 4.5 falls short both because thinking counts against it and because equivalent output takes more tokens on Claude Haiku 5.5. Raise it or lower the effort level.

To switch thinking off, send `thinking: {"type": "disabled"}`. For a workload that ran on Claude Haiku 4.5 with no thinking or a small budget, choose a lower effort level, at which Claude Haiku 5.5 thinks less and can skip thinking on simpler requests.